**Questions and Answers: The Intuit TurboTax Plugin for Claude**

*What does the plugin say it provides?*
Its listing in the Claude marketplace says that users can get fast federal tax estimates and discover filing options. The listing describes the tools that do this as "Intuit TurboTax-powered."

*Which kind of tax do the estimates cover?*
The listing specifies federal tax estimates.

*Is human help available through it?*
Yes, according to the listing. Users who are ready for expert help can connect with tax pros, whom the listing calls "trusted."

*How many tools does it list, and what are they called?*
There are three: `tax_estimate`, `expert_search` and `tax_filing_options`. Each identifier is written in lowercase with underscores between the words. Two begin with "tax," and the third refers to experts.

*What does a user accept by connecting it to Claude?*
Connecting carries two effects. The user agrees to the Intuit TurboTax Terms of Service, and the user acknowledges Intuit's Global Privacy Statement. The listing links to both documents on intuit.com: the terms at https://www.intuit.com/legal/terms/en-us/turbotax/online-license/ and the privacy statement at https://www.intuit.com/privacy/statement/.

*Whose documents are these?*
The Terms of Service are those of Intuit TurboTax, while the Global Privacy Statement is Intuit's.